# Design note: clearer feedback in the Claude Code VS Code extension, version 2.1.336

Several changes to the VS Code extension in Claude Code 2.1.336, released December 3, 2026, concerned what the extension tells a person and when. "New look" below refers to the newer of the extension's two interface designs.

**Before a loss.** Permission prompts are the requests that ask for approval of an action. The release improved them to show a warning when removing a worktree, a separate git working copy, would discard work.

**After a failed start.** The error banner changed in three ways. It offered Try again after more failures, its text named the fix for a missing program or wrapper, and keyboard input went back to the message box.

**During server setup.** In the dialogs for MCP (Model Context Protocol) servers, a claude.ai connector's sign-in began stating how it ended. The Command field split a plain command line that was pasted into it. In the new look, the page for a server displayed both its scope and its address.

**Through a screen reader.** Two announcements were corrected. The phrase "Ready for your input." had been cutting off Claude's last reply in VoiceOver, and after the release it no longer did. The new look also stopped saying an agent's state twice.

Two of these changes were tied specifically to the new look: the scope and address on a server's page, and the end of the repeated agent state.